**Planning spend for a team of agents**

When sizing a spending limit for a coordinator and its workers in Claude Managed Agents (beta), plan for the combined total. There is no way to reserve a portion for one thread or to hold another thread to a smaller allowance. What each thread consumes is valued at the price of its own served model, and all of it counts against a single figure. That figure is the session budget, a cap shared across all threads in the multiagent session.